**Q: My html-plan block stops halfway through, right where I wrote a generic type with angle brackets, and packing fails. What did I do wrong?**

The block's text is probably sitting directly in the element. In html-plan, a plugin in the anthropics/claude-plugins-community repository that turns a plan into one HTML page, every block's source text goes in a `<script type="text/plain">…</script>` element, and that element must be the block's first child. Inside it, `<`, `>` and generics are safe. Without the wrapper, the first stray `<` cuts the block short, and pack, the step that bundles the page into a single file, reports an error.

```html
<doc-machine name="msg">
<script type="text/plain">
machine msg initial scheduled
state scheduled   # Saved. Waiting for its time.
state sent      final   # Moved to Sent.
scheduled -ok-> sent : 250
</script>
</doc-machine>
```